Background compaction without the `compact-2026-09-04` beta changes history on Claude Fable 5.2 in a way that has no natural append-only equivalent. For a shape like this, the outcome is a decision instead of a code change, and recording it keeps the next person from reopening the question. A Claude API preserved-thinking migration report therefore notes the measurement, the cost of retaining the edit and the selected setting in a dedicated section, "Causes measured and decided".